In the Claude Messages API, the stop reason `schema_enforcement_failed` reports that a response produced with structured outputs or strict tool use does not match the schema the developer supplied. Such mismatches are rare. The value appears in `stop_reason`, the field on every successful response that explains why generation ended, and it can be returned on models later than Claude 5.5. A response that carries it should be discarded, and its tool calls should not be run.